# Comparison: five per-item daily endpoints in the Claude beta organization Analytics API

Five endpoints in the Claude platform's beta organization Analytics API report on projects, connectors, skills or plugins. Each is a `GET` request, and each covers a given day.

| Operation | Path | What it returns | Paging |
|---|---|---|---|
| Get Chat Project Usage | `/v1/organizations/analytics/apps/chat/projects` | Per-project activity | Cursor-based pagination |
| Get Project Usage | `/v1/organizations/analytics/projects` | Per-project activity | Cursor-based pagination |
| Get Connector Usage | `/v1/organizations/analytics/connectors` | Per-connector usage | Cursor-based pagination |
| Get Skill Usage | `/v1/organizations/analytics/skills` | Per-skill usage | Cursor-based pagination |
| Get Plugin Usage | `/v1/organizations/analytics/plugins` | Per-plugin install and invocation usage | Pagination |

Projects are the only item with two endpoints. Both carry the same one-line description, which is per-project activity for a given day with cursor-based pagination. They differ in name and in path, since the chat version includes the segment `apps/chat` before `projects`.

Connectors and skills form a matching pair. One endpoint lists usage by connector and the other lists usage by skill, with the same daily scope and the same cursor-based paging.

Plugins stand apart in two ways. Get Plugin Usage names two kinds of usage, installation and invocation. Its description also says only "with pagination", while the other four specify cursor-based pagination.